A developer's research agent gets more expensive the longer it works, and columns of raw token counts in his logs don't reveal which turn made the conversation balloon.

The Python notebook in the Claude Cookbook guide "Cost Optimization on the Claude API" defines a helper that draws per-turn context size as a solid bar for the tokens the model saw:

```python
def context_bar(label, seen, prev=None, cache_w=None, cache_r=None, *, full=180_000, width=44):
```

Passing `prev`, the previous turn's count, shows the turn-over-turn token delta. The `cache_w` and `cache_r` arguments log how much of the turn was a cache write versus a cache read under prompt caching, which reuses tokens on later turns instead of reprocessing them. With invented numbers:

```python
context_header()
context_bar("turn 5", 90_000, prev=75_000, cache_w=15_000, cache_r=75_000)
```

Since 90,000 is half of the default `full=180_000`, the bar fills 22 of 44 characters, and the delta reads (+15,000). The notebook's `context_header()` prints the column labels.